**Is the Claude Cowork product guide written for you? A decision guide**

Anthropic publishes a product guide for Claude Cowork, a version of Claude that carries out multi-step tasks on a user's behalf, works through the user's connected work apps, and both reads and writes files on the user's computer. Three questions help a reader decide whether the guide fits their situation.

**1. Is your role one the guide names?** Its stated audience includes recruiters, marketers, researchers, operators, PMs and analysts. Someone holding one of those jobs is directly addressed.

**2. If your role is not listed, what fills your day?** The guide also covers anyone else who spends the working day moving information from one system to another. The list of titles is therefore open, and the deciding factor is the kind of work a person does.

**3. Where does your effort go after an AI tool replies?** According to the guide, most AI tools are conversational: you ask in a chat window and receive an answer, but building the spreadsheet, assembling the deck, writing up the doc or actually sending the email is still left to you. If that follow-on work is the part you recognize, it is the gap the guide says Claude Cowork addresses, describing the product as "built for the work, not just the answer."

A yes to the first question, or a day that matches the description in the second, places you in the audience Anthropic names. The third question points to the distinction the guide draws between Claude Cowork and chat-based tools: Claude Cowork acts on files, connected apps and tasks with several steps.